A DevOps engineer has an automated job in which Claude checks on containers with a command whose format argument contains `{{json .State}}`. A rule permits the command, yet after an upgrade it no longer runs straight through. The job does not use auto mode.

The cause is a change to Bash handling in Claude Code 2.1.359, dated January 5, 2027, which affected SDK apps and the GitHub Action. Outside auto mode, commands with rare syntax like `{{json .State}}` began going to `canUseTool` or being denied, even if an allow rule matches them.

Adjusting a matching allow rule therefore misses the problem, because a match stopped being enough for such commands. In an SDK app, the engineer should expect the command to arrive at the app's `canUseTool` and decide it there. Where it does not reach `canUseTool`, the other outcome is a denial.